**Retrying "bad JSON" that was really an auth failure**

Consider a client that re-issues its Claude API request whenever anything is thrown from the stream. If the real cause is failed authentication or a rate limit, the code diagnoses malformed tool input and retries for the wrong reason. Handlers for `eager_input_streaming` tools avoid this with three rules: set a maximum number of attempts, catch only the error for unparseable JSON, and rethrow the SDK's typed API errors, including `AuthenticationError` and `RateLimitError`.